**`AudioEventListener.h` in the Zoom plugin's Windows Meeting SDK guide**

`AudioEventListener.h` is the example header that declares the audio listener class in the partner-built Zoom plugin's architecture guide for the Zoom Windows Meeting SDK. After `#pragma once`, it includes four headers in this order: `<windows.h>`, `<cstdint>`, `<meeting_service_components/meeting_audio_interface.h>` and `<iostream>`. It then brings the SDK's namespace into scope before declaring the class.

```cpp
#pragma once
#include <windows.h>
#include <cstdint>
#include <meeting_service_components/meeting_audio_interface.h>
#include <iostream>

using namespace ZOOM_SDK_NAMESPACE;
```